The `error_code` field of an `advisor_tool_result_error` explains why a call to the advisor model failed in the Claude API's advisor tool (beta). It has seven values:

| `error_code` | Meaning |
| --- | --- |
| `max_uses_exceeded` | The turn hit the tool definition's `max_uses` cap; later advisor calls in that turn get this error too. |
| `too_many_requests` | The advisor sub-inference was rate-limited. |
| `overloaded` | The advisor sub-inference ran into capacity limits. |
| `prompt_too_long` | The transcript was larger than the advisor model's context window. |
| `execution_time_exceeded` | The advisor sub-inference timed out. |
| `model_not_found` | The configured advisor model is not available. |
| `unavailable` | Any other advisor failure. |